Permission relay is an opt-in ability of Claude Code channels, which are MCP servers that push events into a session. A channel that relays permission prompts forwards Claude Code's tool approval prompts, so the user can approve or deny tool use remotely. The option is for channels that have a trusted sender path. Channels are in research preview, and Team and Enterprise organizations must explicitly enable them.